The head of a customer support team has been offered engineering time to turn recorded calls into text. He has to pitch what the team would do with those transcripts, and he wants to start from the uses considered most worthwhile.

The Scribe skill in the Zoom plugin for Claude (anthropics/knowledge-work-plugins) has a "Samples Validation" reference that reviewed two Zoom blog posts, `introducing-zoom-ai-services` and `voice-insights-modernize-customer-support-with-scribe`. According to that reference, the posts reinforce the highest-value downstream use cases, meaning the work that builds on Zoom Scribe's output:

- post-call summaries
- ticket enrichment
- compliance/audit logging
- searchable archives
- customer-support QA workflows

He can frame his pitch around the items that match his team's work, such as ticket enrichment and QA workflows. The reference considers the posts useful for this kind of scenario framing, though not as authoritative API documentation.